**`processWrapper` setting in Claude Code**

`processWrapper` prefixes Claude Code's background processes with a corporate launcher, a program that applies sandboxing, network controls, or credential injection. It covers the supervisor that hosts background agents, the supervisor's workers, and other background processes. An equivalent environment variable, `CLAUDE_CODE_PROCESS_WRAPPER`, wins when both are set. That variable must come from managed settings or `~/.claude/settings.json` and not from a shell export, because the supervisor inherits only the environment of the shell that starts it first.